**If I stop sharing a Claude artifact that a colleague installed as an app, do the programs it launched on their machine die immediately?**

Not necessarily. In the Install as app beta, when a user loses access to an installed artifact app, for example because its owner stops sharing it, the programs the app started do stop. That can take up to about 20 minutes.

The delay can run longer while Claude is unable to check on their side, such as when it's offline, signed out, or using another organization. When your colleague next opens the app, Claude usually offers to uninstall it because the artifact is no longer shared with them.